Quality is not the complaint about a grocery chain's shelf-label translator. It runs on the Claude API, scores well on its test cases, and store managers trust it. The complaints are the monthly bill and the wait for each batch of labels. The developer assumes an improvement loop is only for raising accuracy and plans to trim things by guesswork.

The `/claude-api hillclimb` workflow covers this goal too. Hill-climbing improves a Claude-powered app against a fixed eval, a scored set of test cases. The number being moved is usually the quality score, pushed up, but just as often it is cost or latency, pushed down while quality holds.

For the translator, the developer makes cost or latency the target. Each round changes something in the codebase and reruns the eval, and the quality score shows whether the translations are still as good.